# App-behavior keys and managed precedence in Claude Desktop

App-behavior keys are the Claude Desktop settings that an MDM profile or registry policy can set without taking over the whole configuration, such as an update policy, a restart window or a proxy. When a profile holds only such keys, the configuration window remains editable and the local configuration, a bootstrap server and the Enterprise Admin Console still supply values. The profile does still change some behaviors on the device, and certain keys come from the profile alone.

Each key that the profile sets is read from the profile alone. Some keys extend that treatment to related keys, since another source's value could undo the profile's setting. A local `egressProxyPacUrl`, for instance, would take precedence over the profile's `egressProxyUrl`, so the app ignores it.

In Claude Desktop 18.19841.0 and later, the relationships are:

| Set in the profile | Also taken from the profile alone |
| - | - |
| Any of `disableAutoUpdates`, `releaseChannel`, `autoUpdaterEnforcementHours`, `autoUpdaterIdleRestartHours` | `disableAutoUpdates`, `releaseChannel`, `updateViaUpdatesHost`, `egressProxyUrl`, `egressProxyPacUrl`, `relaunchEnforcementHours` |
| `installedUpdateEnforcementHours` | `installedUpdateEnforcementEnabled` |
| `relaunchEnforcementHours` | `configRecheckIntervalMinutes` |
| `configRecheckIntervalMinutes` | `relaunchEnforcementHours` |
| `egressProxyUrl` | `egressProxyPacUrl`, `relaunchEnforcementHours` |
| `egressProxyPacUrl` | `egressProxyUrl`, `relaunchEnforcementHours` |

Ten keys affect only themselves: `installedUpdateEnforcementEnabled`, `updateViaUpdatesHost`, `disableWslSessions`, `claudeCodeProcessWrapperEnabled`, `builtinBrowserClientCertificateHosts`, `remoteFileDownloads`, `organizationAnnouncement`, `deploymentLogo`, `disableConfigDeprecationWarnings` and `sshHostProgramsPreinstalled`.

Some relationships run one way. Setting `releaseChannel` claims `updateViaUpdatesHost`, but setting `updateViaUpdatesHost` claims nothing else.